An Artifact that once existed may be absent from a Claude Compliance API listing because it is gone or because its organization is gone. Permanent deletion takes it out of the results, removal by data retention does the same, and so does deleting the child organization that owned it. The endpoint with these exclusions is List Code Artifacts, `GET /v1/compliance/apps/code/artifacts`, which otherwise lists Artifacts owned by organizations under the parent organization.